`"refusal"` and `"max_tokens"` are two `stop_reason` values under which a Claude API structured output, meaning a response held to a JSON schema, cannot be trusted as is. With `"refusal"`, Claude declined for safety reasons, and what it returned may not match the schema. With `"max_tokens"`, the output may be incomplete, and the remedy is a higher `max_tokens` on the request.

```python
if response.stop_reason == "refusal":
    ...  # output may not match the schema
elif response.stop_reason == "max_tokens":
    ...  # output may be incomplete; increase max_tokens
```